**I assumed the strict and flexible sample report templates in the skill-creator's output-patterns.md have different sections. Is that so?**

No, they share one skeleton. In that reference file, part of the skill-creator skill in anthropics/financial-services, both sample templates start with `# [Analysis Title]` and continue with three sections: Executive summary, Key findings and Recommendations. The difference lies in how much deviation the wording allows. The strict sample opens with "ALWAYS use this exact template structure:" and fills Key findings with lines such as "Finding 1 with supporting data". The flexible sample opens with "Here is a sensible default format, but use your best judgment:" and puts "[Adapt sections based on what you discover]" under the same heading.